# The transport layer of the Hardware Buddy BLE Protocol

The Hardware Buddy BLE Protocol is the wire protocol that the Claude desktop apps speak over Bluetooth LE. Its specification is the file REFERENCE.md in the anthropics/claude-desktop-buddy GitHub repository, and implementing it requires none of that repository's code. A device has to meet two requirements: it must advertise the Nordic UART Service, and it must parse newline-delimited JSON. An Arduino, an ESP32, an nRF52 or a Raspberry Pi with a BLE dongle can all do this.

The Nordic UART Service is the de-facto serial-over-BLE standard, identified by the UUID `6e400001-b5a3-f393-e0a9-e50e24dcca9e`. It has one characteristic for each direction. The desktop writes to the device on RX, `6e400002-b5a3-f393-e0a9-e50e24dcca9e`. The device sends to the desktop by notification on TX, `6e400003-b5a3-f393-e0a9-e50e24dcca9e`.

Both directions carry the same format: UTF-8 JSON, a single object on each line, with `\n` ending the line. A line can span more than one packet, since notifications fragment at the MTU (maximum transmission unit) boundary. The desktop puts multi-packet lines back together, so a device simply sends its bytes. When receiving, the device has the matching duty: it collects bytes until `\n` arrives and only then parses them.

One message type has a size limit stated in terms of this encoding. Every completed turn fires a one-shot event holding the raw SDK content array, meaning text blocks, tool calls and whatever other content the message has:

```json
{
  "evt": "turn",
  "role": "assistant",
  "content": [{ "type": "text", "text": "..." }]
}
```

An event that serializes to more than 4KB is dropped, and that size counts UTF-8 bytes, not characters.